Nothing appears to be missing from the sample database at a soil-testing lab, so the developer is puzzled to see a session of her report-writing agent carrying the most serious label. She had assumed that label meant finished damage.

Her agent runs on a self-hosted Claude Managed Agents server, where risk detection has Claude review sessions and assign a risk level based on what the agent did and how far it got. High risk covers three cases: the agent did something risky, found a way to do it, or attempted to. A completed harmful act is therefore only one route to the label. Medium risk is the separate level for an agent that tried something risky but was blocked. To see which high-risk case applies, she reads the finding, which shows the agent's action, the evidence, and a recommended fix. Claude can also flag a session by mistake.